Tomás maintains translation tooling for a publisher. He keeps improving a glossary agent, yet the coordinating agent's runs still get the old revision.

The cause lies in how `anthropic_beta_agent`, the Managed Agents resource of the Anthropic Terraform provider (public beta), treats entries at `multiagent.multiagent_20261001.workflows.enabled.predefined_agents.agent`. These entries list agents that a run's plan can use. With `version` omitted, an entry stays at the version that was latest when the agent was added. Removing `version` later keeps the current version. An omitted version moves to the latest when `id` or the entry's position in the list changes. To follow new versions, Tomás sets it to the glossary agent's own `version`:

```terraform
resource "anthropic_beta_agent" "glossary" {
  model = { id = "claude-opus-5-5" }
  name  = "Glossary"
}

resource "anthropic_beta_agent" "coordinator" {
  model = { id = "claude-opus-5-5" }
  name  = "Coordinator"
  multiagent = { multiagent_20261001 = { workflows = { enabled = {
    predefined_agents = [{ agent = {
      id      = anthropic_beta_agent.glossary.id
      version = anthropic_beta_agent.glossary.version
    } }]
  } } } }
}
```